Fatima administers developer tooling at a logistics company whose engineers run Claude Code with Sonnet 5.5 through Amazon Bedrock. A friend who uses an API key says that adjusting effort mid-task costs him nothing, yet her engineers report a slow, expensive turn each time they do it.

She should check the installed version. Fable 5.1 and later, Opus 5.5 and later, Sonnet 5.5 and later, and Haiku 5.5 can keep the prompt cache, the API's reusable processing of the conversation, across an effort level change. On Amazon Bedrock, Google Cloud's Agent Platform, or a Claude apps gateway, that requires Claude Code v2.1.347 or later.

The version isn't the only condition. Where `CLAUDE_CODE_DISABLE_EXPERIMENTAL_BETAS` is set, or the organization has a HIPAA configuration, the request after an effort change has no cache hits.